Helen's bank runs its account programs on a mainframe, and she has no way to build them on her laptop. She assumes this rules out an automated rewrite. Under the `modernize-transform` command of the Code Modernization plugin it does not, because the legacy stack is "advisory, never a blocker".

Claude is told to try a syntax-only compile of the module and carry on whether or not it succeeds. The reasoning is that legacy code often cannot build locally by nature. CICS and IMS programs have no local translator, and their real runtime is a mainframe that is not at hand. The target stack is treated differently: its toolchain is required, and Claude stops if that one is missing. For Helen, a failed legacy compile changes how equivalence is proved, moving the tests to recorded outputs, and the work continues.